A dozen browser tabs, a few directories, and an afternoon spent reading documentation: that is the usual cost of locating the right API, according to one Claude marketplace listing. The same page claims that this whole process can shrink to a single question put to Claude. The claim comes from Jentic, an API search tool, about its own product.